A lawyer reviewing a DMCA draft needs to know where each citation came from and whether it still needs checking. In Anthropic's claude-for-legal repository, the instruction to Claude is that every cite included carries a tag for its origin and a flag for verification, and that nothing is silently supplemented. Inventing citations appears on the list of things that the ip-legal plugin's `/ip-legal:takedown` skill says it does not do.